**I'd like my tagging job to skip device-locked claude.ai projects up front. Which API field flags them?**

None does. No API shows which projects are protected with trusted devices, so you can't filter them out in advance. The protection applies to projects in claude.ai's new projects experience and lets people use such a project only on a device that they registered as trusted. Your job meets it indirectly: an Admin API key isn't tied to a device, so a request for a protected project's tags returns a `404`, the same error as for a deleted project. Build the job to tolerate that response. The project keeps its tags either way. The project tag endpoints are in beta under `ce-project-tags-2026-10-09`.